Marco limited the models and tools for his robotics team in the Enterprise Admin Console. The limits vanished for one engineer after she logged in from her terminal, while another engineer's prompts were refused outright.

His console has **Gateway-managed Claude Code** on, with **Interactive sign-in** and no identity provider. In that setup, a provider that the developer or the computer set stays in use until the developer runs `/login` in Claude Code. After that, the session follows the gateway's own settings, and none of the console settings apply. That explains the first engineer.

The second engineer's computer lists the organization in `forceLoginOrgUUID`. On such a computer, Claude Code doesn't sign in to the gateway. It refuses prompts unless the developer or the computer set a provider or `ANTHROPIC_BASE_URL`.